**Our form-filling step has to behave the same way on every run. Should I describe the procedure in prose in my Agent Skill, or is there a sturdier option?**

Ship it as code. An Agent Skill (a directory of instructions, scripts and reference files that Claude uses when relevant) can bundle executable scripts such as `fill_form.py` or `validate.py`. Claude runs them using bash, which gives you a deterministic operation, and the script's code is not loaded into context along the way.

Each kind of Skill content has its own strength: instructions give flexible guidance, resources serve factual lookup, and code provides reliability. Since repeatability is what you're after, put the logic in something like `scripts/fill_form.py` and mention that script in `SKILL.md` so Claude executes it.